An operator estimating peak load on a self-hosted Claude Managed Agents server should count workflow agents as extra work. When a dynamic workflow (beta) runs a script that launches many agents, those agents do not come out of the server's 128 other turns. As many as 128 of them can run concurrently in addition to those turns. Both numbers apply to each server under the default `scheduler.max_concurrent_turns`.